**Tabs, spaces and a replacement that finds nothing**

If a file indents a line with four spaces and the requested search text begins with a tab, the two are not the same text. That difference matters when Claude edits through the text editor tool of the Claude Messages API (`str_replace_based_edit_tool`, type `text_editor_20250728`), because its replacement command depends on an exact match that includes whitespace and indentation. The command is `str_replace`. The text that must agree with the file travels in `old_str`, while the substitute text travels in `new_str`.